**Q: I opened `prompts/04` in the Claude Code Migration Kit and it's tiny. I take it that's intentional, and that I'm also meant to leave the compiler off while translating?**

Both readings are right. The kickoff prompt for Step 3 (Translate everything) is deliberately short because, by that stage, the rulebook is the prompt: the translation decisions were already written down in Step 1 and stress-tested in Step 2. The compiler is not run during Step 3, since it grades everything at once in Step 4 (Compile). There is one exception. If the target language's typecheck is cheap, as with TypeScript or Go, Step 4 dissolves into Step 3 and the typechecker runs inside every unit's loop.